**How a failed storage verification check is represented**

When a verification attempt for customer-owned storage in a Google-managed project fails a check, the Claude API's beta Data Controls API has an object for describing it. Customer-owned storage here means the customer's own Cloud Storage bucket, set per region. A single object covers a single failed check, and its type is `BetaGoogleManagedProjectStorageFailedCheck`.